Five scopes are approved when a Global Admin accepts Graph access for Claude for Outlook. Four carry the `https://graph.microsoft.com/` prefix: Mail.ReadWrite, Calendars.Read, People.Read and User.Read. The fifth, offline_access, has no prefix. They are joined with `%20` in the `scope` parameter of a request to the `/organizations/v2.0/adminconsent` endpoint, alongside the client ID and redirect URI. The result is the Microsoft Graph consent URL supplied by `/claude-for-msft-365-install:consent`:

```
https://login.microsoftonline.com/organizations/v2.0/adminconsent?client_id=c2995f31-11e7-4882-b7a7-ef9def0a0266&scope=https://graph.microsoft.com/Mail.ReadWrite%20https://graph.microsoft.com/Calendars.Read%20https://graph.microsoft.com/People.Read%20https://graph.microsoft.com/User.Read%20offline_access&redirect_uri=https://pivot.claude.ai/auth/callback
```